**Customer unlinks in Linked billing are not reported to the app**

An unlink is a customer's removal of an app from the Linked platforms page in their Claude Console, which ends the Linked billing (Claude Platform, beta) connection. Anthropic doesn't inform the app's developer when it happens. No webhook event fires, and no email goes to the developer. Each app therefore has to decide how often it checks whether its customers are still linked.